**Q: Should I budget several more weeks for a second review before our own Claude API calls get EFS? The first approval came via a vendor.**

There's no second review to plan for. The approval your company received by applying from a vendor's link also covers requests that you send to Anthropic yourself. What remains is setup: follow the Finish setup steps on the main apply page for Enterprise Frontier Safeguards (EFS, in beta), rather than the vendor-link steps, where the vendor connects your bucket and key.

The EFS limits still hold. It's for your organization's internal use only unless Anthropic approves your company to offer EFS to customers, and an organization with HIPAA readiness turned on can't get it.